A GitLab project that sits inside a subgroup has three names in its path, and an issue mention written with all three isn't clickable in Claude Code. Clickable issue references are limited to exactly two parts before the number, as in `owner/repo#123`. Claude Code therefore shows a nested GitLab path, for example `group/subgroup/project#123`, as ordinary text in Claude's reply.